**Where to set Claude Code's default model and its available models**

Changing the model that Claude Code starts on and changing the models it is allowed to use are separate tasks in Claude Enterprise, and they can be done in different places. To pin the default for Claude Code, an organization can use Claude Code's managed settings, the same place where its file, command and network boundaries are written. To govern which models Claude Code can reach, it goes to the organization settings and opens the Models page.